"Stateless core" is the name Anthropic's Claude changelog gave to one change in the fifth spec release of the Model Context Protocol (MCP), announced on July 28, 2026. With this change, MCP moved away from being a bidirectional stateful protocol and adopted a request/response model. The stated result is that MCP servers can deploy on serverless and edge infrastructure.